**Installing the productivity plugin**

The productivity plugin from Anthropic's knowledge-work-plugins repository is installed with two commands, run in this order. The first adds the repository `anthropics/knowledge-work-plugins` as a plugin marketplace. The second installs the plugin from it, using the identifier `productivity@knowledge-work-plugins`, which joins the plugin name to the marketplace name.

```
claude plugin marketplace add anthropics/knowledge-work-plugins
claude plugin install productivity@knowledge-work-plugins
```